**Q: I want to take my published Claude chat artifact offline for a week while I rethink it, then publish it again. Just hit "Unpublish," yeah?**

Don't, if you plan to bring it back. "Unpublish" does revoke access to a published Claude chat artifact (a legacy artifact published on a Free, Pro, Max, or Ultra plan), but it can't serve as a pause. After you unpublish, that artifact can't be published again, and sharing it later means creating a new artifact.

Data is lost as well. Unpublishing permanently deletes any personal and shared storage data that the artifact used, so information it saved for you or for the people using it won't be recoverable.